To show which parts are switched on, the workshop dashboard depends on unfinished stub functions that still raise `NotImplementedError`. For that reason the coding agent is told to leave later stubs alone, even when it can see them and they look easy. It completes a single part per request, handles any earlier unfinished part first while telling the learner so, and then stops. Only an explicit request like "build everything" lifts the limit. These instructions appear in the AGENTS.md of Anthropic's "Ship Your First Managed Agent" workshop on Claude Managed Agents.